In the middle of a tricky database migration, Yuki noticed that Claude Code had condensed the conversation on its own, just when she wanted the earlier detail intact. She would rather choose that moment herself, such as between migration steps.

The condensing is called compaction, and `DISABLE_AUTO_COMPACT` gives her explicit control over when it occurs. Setting it to `1` disables automatic compaction along with idle compaction, while the manual `/compact` command remains available:

```bash
export DISABLE_AUTO_COMPACT=1
claude
```

Yuki now types `/compact` once a step is finished. The variable overrides the `autoCompactEnabled` setting, so automatic compaction stays off even if a settings file has that option turned on. The same rule explains a common puzzle: when `autoCompactEnabled` appears to be ignored, `DISABLE_AUTO_COMPACT=1` may be set in the environment.